**Data can leave through an allowed host**

Even a short list of allowed hosts leaves an exit open in a self-hosted Claude Managed Agents (beta) sandbox. Sandbox code that holds its own Developer API key can call the Claude API and invoke features that reach other servers, the MCP connector among them. Since the `cma-sandboxes` Helm chart restricts destinations and not what is sent to them, it offers no defense here. The allowed host that serves as the exit is `api.anthropic.com`.